When a self-hosted runner's orchestrator is told to stop with the SIGTERM signal, a poll may still be in flight and spawn hooks may still be running. Since Claude Code 2.1.299, that work can be given a time limit in seconds to complete, while the orchestrator ceases polling. The limit is passed to `claude self-hosted-runner orchestrator` through the `--shutdown-drain-sec` flag.